Noor looks after a design agency's computers, most of which use Anthropic's models through claude.ai. She exported a Group Policy template from the window where she had been editing Claude Desktop settings, and the settings for those machines are not in it.

Claude Desktop offers templates (lists of manageable settings with no values) in two places, and they differ in scope. The **Export** menu of the configuration window, opened through **Developer → Configure Third-Party Inference…**, gives the ADMX template and Profile Manifest with third-party settings only.

For the claude.ai devices she needs **Developer → Export Configuration Template…**, available after **Help → Troubleshooting → Enable Developer Mode**. Under **Settings to include**, she leaves **Standard Claude Desktop** selected, and keeps **Third-party inference** too if some devices use the agency's own inference provider.